**Q: My CMEK setup runbook has three steps: register, validate, attach. On Claude Platform on AWS I can't find anything to call for step two. What am I missing?**

Nothing is missing on your side. Claude Platform on AWS has no validate endpoint for CMEK (customer-managed encryption key) external keys. Validation happens at the moment a key is attached to a workspace, so the runbook shrinks to two steps: register the key, then attach it, and treat the attach step as the check.

The external-key and workspace endpoints do work on AWS, through Amazon's gateway with requests signed by your AWS credentials; Admin API keys and OAuth tokens don't work there. If you would rather skip scripting, the Claude Console can also register keys and attach them.